**Reviewing a pull request: `file_id` is nested under `source` in one Claude content block and sits at the top level in another. Is one of them a bug?**

Both can be correct, because the Claude Messages API uses two shapes for Files API references. Check the block's `type`.

A `document` or `image` block wraps the reference in a `source` object whose `type` is `file`:

```json
{"type": "document", "source": {"type": "file", "file_id": "file_011CNha8iCJcU1wXNR6q4V8w"}}
```

The `container_upload` block, which sends a file to the code execution tool, carries no `source` object at all. Its `file_id` sits directly beside `type`:

```json
{"type": "container_upload", "file_id": "file_011CNha8iCJcU1wXNR6q4V8w"}
```

Flag the pull request only if the shapes are swapped: a top-level `file_id` on `document` or `image`, or a `source` on `container_upload`.